The IronFlock connector gives Claude users several ways to examine industrial operations. They can explore industrial projects, connected machines and IoT devices. They can analyze machine telemetry, production data and operational KPIs (key performance indicators) using natural language. The connector also supports querying project databases, investigating anomalies and identifying operational issues.